The `tear-sheet` skill of the S&P Global plugin, in Anthropic's anthropics/financial-services repository, lists in its description the requests that should trigger it. These include a tear sheet, company one-pager, company profile, fact sheet, company snapshot or company overview document, especially when a specific company name or ticker is mentioned. The description adds equity research summaries, M&A company profiles, corporate development target profiles, sales/BD meeting prep documents and any concise single-company financial summary.